Before opening a second food truck, Luis typed a one-line question about local demand into a chatbot, received a polished summary, and nearly signed a lease on the strength of it. His partner asked how he knew any of it was right, and he had no answer.

The skill Luis lacks is taught in the Claude Academy course "AI Fluency for small businesses" as the Description-Discernment loop, which pairs two competencies of the course's 4D Framework. The course applies this loop to real research. Learners practice crafting effective, context-rich prompts, and they practice critically evaluating AI-generated research before acting on it. For Luis, that means giving the chatbot real context about his business in the prompt and then examining the results critically before committing money. The part called "The Description-Discernment loop" has 1 lesson.